**Planning memo: a hands-off "implement, then review" pipeline on Claude Opus 4.8**

**Goal.** An engineer files one request. A coding agent implements it, a reviewer stage lists possible bugs, and a ranking stage orders those findings.

**Implementation stage.** We want good code and efficient token use from Claude Opus 4.8. The agent therefore runs at `xhigh` or `high` effort (effort is the parameter that trades capability for speed and cost), offers an auto mode, and asks the engineer for input as seldom as possible.

**Request form.** Fewer check-ins put more weight on the first message. The form collects the task, the intent, and the relevant constraints, and all three go into the first human turn. Claude Opus 4.8 works more autonomously than prior models, so a clear and accurate brief gets the most from it and limits the additional tokens that it spends after user turns.

**Reviewer stage.** Because ranking happens later, Claude Opus 4.8 must be told outright that this stage is for coverage and that filtering belongs elsewhere. The prompt is:

```text
Report every issue you find, including ones you are uncertain about or consider low-severity. Do not filter for importance or confidence at this stage - a separate verification step will do that. Your goal here is coverage: it is better to surface a finding that later gets filtered out than to silently drop a real bug. For each finding, include your confidence level and an estimated severity so a downstream filter can rank them.
```

**If ranking ships late.** The reviewer can launch first, since this prompt is usable without a real second step. Ranking stays in the plan because separating confidence filtering from bug finding often helps.